A data engineer at a university library wants to label a container of agent memories with everything he knows about it: twenty tags, one of them a long paragraph about the cataloguing project. Before writing the import, he needs to know how much fits.

The labels are the `metadata` of a memory store, changed through the Claude API's beta Update a Memory Store endpoint, `POST /v1/memory_stores/{memory_store_id}`. Three limits apply. After the update, the metadata can hold at most 16 key-value pairs. Keys are 1 to 64 characters long. Values are at most 512 characters.

Twenty tags is four too many. The limit of 16 counts the result of the change, and keys he omits keep their values, so existing pairs count too. He can free room by setting unwanted keys to `null`. A paragraph of up to 1,024 characters fits in `description` instead.